Planning the next follow-up with one lead or several, so that none of them is forgotten, can be done by placing a task on each GoHighLevel contact with a clear title, date and time. Within the Lead Follow-Up for GoHighLevel plugin from MakeBox, these reminder tasks are created by the skill `set-follow-up-reminders`.